A graduate student writing a lab helper in Python has been scanning Claude's sentences with string matching to guess which values it wants passed to her function. The guesses break whenever the wording changes.

The Claude API already hands her those values in structured form. When Claude wants a tool to run, its response includes a tool use block, and that block's `input` attribute is a dictionary of the arguments Claude wants to pass to the function. She reads it like this:

```python
tool_use = next(b for b in response.content if b.type == "tool_use")
tool_use.input
```

The first line locates the block by type rather than by position, since Claude doesn't always put text before it. The second line gives her the argument dictionary, ready to be handed to her own function, so the string matching can be deleted.